**Setup tokens on a tunnel that uses your own certificates**

A setup token is a Claude Enterprise MCP tunnel credential whose holder can add or revoke a certificate authority (CA) on the tunnel until the token is revoked or expires. If one exists and you choose "Your own CA" or "Your own server certificate", revoke it and check the tunnel's CAs before you set up the certificates. An Owner revokes it under **Setup tokens** on the tunnel's page. The later revocation step in the Docker Compose setup can then be skipped.